Cleaning readings from a network of weather stations takes an agent on the Claude API around sixty turns. Each turn returns a big block of sensor data, and the blocks from stations finished long ago are still in the conversation, billed again with later requests.

Bulky results piling up across a long loop call for server-side context editing or server-side compaction. Both shrink the accumulated history on the server side, so the developer writes no trimming logic.

Neither is worth using when loops are short or when the content to be cleared is still needed. An agent that later compares one station against earlier ones needs those blocks. There is also a price to weigh: every edit breaks the prompt cache from the edited point onward. The developer applies the change on its own and measures pass rate and cost per task before keeping it.